`403 Forbidden` is the status that a call returns when a Claude Admin API key lacks a scope, meaning a permission, that the endpoint needs. You may meet it while testing a program on a replacement key, before the old key is deleted. Read the error message in that case, because it names the scopes the endpoint accepts. Compare those with the scopes selected for the new key.